The Chrome DevTools plugin from the Claude marketplace is used by asking Claude to interact with the user's running application in Chrome. Its listing illustrates this with example prompts, among them "Open my app at localhost:3000 and click the login button", "Take a screenshot of the homepage on a mobile viewport" and "Check the console for errors after submitting the form".